**Q: `thread` mode works in our support channel but not in the one we share with a partner company. Is our organization missing a feature?**

Probably not, since it works elsewhere for you. Claude Tag's `thread` reply mode, which starts a session in a thread under new top-level messages from workspace members, is never available in these channels:

- one shared with another organization or across workspaces, like yours
- a code channel, meaning one started from another (parent) channel
- one where Claude hasn't been used, even if the same request sets it up

Separately, an organization might not have `thread` at all. Where the mode is unavailable, the Claude Tag API (beta, Claude Enterprise only) returns `400` unless the channel already stores `thread`.